For months, the data team at a research lab exported Claude Code metrics and logs from their laptops to a shared OpenTelemetry collector. After the lab rolled out a Claude apps gateway and people signed in, the collector went quiet, and the administrator, Tomás, was asked why.

When a signal has no destination under `telemetry.forward_to` in `gateway.yaml`, the Claude apps gateway accepts that signal and discards it. To keep the existing collector receiving data after developers sign in, Tomás adds it as a destination:

```yaml
telemetry:
  forward_to:
    - url: https://otel-collector.internal.example.com
      metrics: true
      logs: true
```

A destination defaults to metrics only, so he enables `logs` because the team exports them, and would enable `traces` if they exported those too. Logs and traces can carry full Bash commands, tool inputs, and file paths, so the collector needs suitable access controls and retention.